No errors, no warnings, and no new version: a volunteer running a food-bank donation thank-you writer keeps upgrading `anthropic` with `pip` and always lands on a 0.x release. The project runs on Python 3.9.

The `anthropic` Python SDK 1.x requires Python 3.10+. On 3.9, `pip` simply keeps resolving the last 0.x release, so the tool continues working and nothing breaks until the project moves. Getting 1.x means raising the Python floor, and that floor can be declared or tested in several places:

- `requires-python = ">=3.9"` in the project metadata
- trove classifiers
- a `3.9` entry in the CI matrix
- tox or nox environments
- a `python:3.9` base image

Dropping 3.9 is a decision for the project's owner. The floor bump and the CI-matrix change are best proposed as their own visible change, separate from the rest of the upgrade.